# How to resume a saved conversation with `query()` in the TypeScript Agent SDK

TypeScript Agent SDK 0.3.142 removed `unstable_v2_resumeSession`. On Agent SDK 0.2.x, that V2 function let an application continue an earlier conversation by its session ID, which suited workflows that ran for a long time or apps that restarted between turns. The supported way to do the same job is the V1 `query()` API with `options.resume`.

**1. Run the first query and keep the ID.** Read `session_id` from any message that the query yields. The V2 `session.stream()` loop exposed the same field, so this line carries over unchanged when migrating.

```typescript
import { query } from "@anthropic-ai/claude-agent-sdk";

const initialQuery = query({
  prompt: "Remember this number: 42",
  options: { model: "claude-opus-4-7" }
});

let sessionId: string | undefined;
for await (const msg of initialQuery) {
  sessionId = msg.session_id;
}
```

**2. Start a second query that names the saved session.** The ID goes into `resume`, next to `model`.

```typescript
const resumedQuery = query({
  prompt: "What number did I ask you to remember?",
  options: { model: "claude-opus-4-7", resume: sessionId }
});
```

**3. Print the reply as readable text.** Keep only messages whose `type` is `"assistant"`, select the content blocks of type `"text"`, and join their `text` values.

```typescript
for await (const msg of resumedQuery) {
  if (msg.type === "assistant") {
    const text = msg.message.content
      .filter((block) => block.type === "text")
      .map((block) => block.text)
      .join("");
    console.log("Resumed response:", text);
  }
}
```

This filtering code also worked on V2 stream messages, so an existing helper can stay. What changes in a migration is where the ID is passed: V2 took it as the first argument of `unstable_v2_resumeSession`, while `query()` takes it as an option alongside the new prompt.